`instructions` on on-demand compaction is a full replacement, not a supplement. The Claude API beta `compact-2026-09-04` summarizes earlier messages using a server-side summarization prompt, and custom `instructions` displace that prompt entirely. The developer's text therefore has to state for itself that the reply should be text only, with no tool call. A blank value is handled as if `instructions` had not been supplied at all.